A customized `manifest.xml`, deployed via the M365 Admin Center, is what points the Claude Office add-in at an enterprise's own cloud instead of Anthropic's API. Producing it involves provisioning the chosen backend (Vertex AI, Bedrock, Azure AI Foundry or an LLM gateway), getting admin consent, and generating the manifest or manifests. Claude guides an enterprise admin through this sequence once the admin starts the wizard from Anthropic's `claude-for-msft-365-install` plugin:

```
/claude-for-msft-365-install:setup
```